Parents in a homeschooling co-op want their planning assistant, which runs on Claude Fable 5.2, to read them what the package says about a child's medicine. Right now it only sends them elsewhere. The developer asks what changing that would take and what it would cost.

The system prompt already holds Anthropic's medication dosing block, the `<medical_guidance>` text that has Claude take a child's over-the-counter dose from the product label. The missing piece is web search, such as the web search tool. Once search is available, Claude checks the label before answering. The Claude Fable 5.2 block adds a second check:

```text
If web search is available, Claude uses it to find the product's label and confirms it against an official copy of the same label, such as DailyMed.
```

The Claude Opus 5.6 block also calls for that confirmation. The trade-off is added latency and search costs, which the co-op has to budget for.